Ayo is writing a parser for a small admin dashboard at a nonprofit and needs to know the outer shape of what comes back after he changes Claude's settings for a Slack workspace.

In the Claude API, the beta Update Slack Workspace endpoint for Claude Tag (`POST /v1/organizations/claude_tag/slack_workspaces/{id}`) has an example 200 response with seven top-level fields: `id`, `created_at`, `settings`, `slack`, `sources`, `type` and `updated_at`. With the contents of `settings` and `sources` emptied for brevity, it reads:

```json
{
  "id": "id",
  "created_at": "2019-12-27T18:11:19.117Z",
  "settings": {},
  "slack": {"workspace_id": "workspace_id"},
  "sources": {},
  "type": "slack_workspace",
  "updated_at": "2019-12-27T18:11:19.117Z"
}
```

His parser finds `workspace_id` nested inside `slack`, not at the top level, and it can check that `type` is `"slack_workspace"` before reading further.